A Claude Code session on the Anthropic API that is set to Opus 4 or Opus 4.1 gets remapped automatically to whichever Opus version is current. Amazon Bedrock, Google Cloud's Agent Platform, and Microsoft Foundry are exceptions, because Claude Code performs no such remapping there. To stop the automatic change on the Anthropic API, give the environment variable `CLAUDE_CODE_DISABLE_LEGACY_MODEL_REMAP` the value `1`, for example under the `env` key of a settings file:

```json
{
  "env": {
    "CLAUDE_CODE_DISABLE_LEGACY_MODEL_REMAP": "1"
  }
}
```